**Q: When a deployment's first user message includes a document, what does Terraform tell me about it? I'm hoping for at least a name so my outputs are readable.**

You get a title along with two other fields. In the `anthropic_beta_deployments` data source of the Anthropic Terraform provider, a `document` block under `items.initial_events.user_message.content` has three read-only attributes:

- `title` (String): the title of the document.
- `context` (String): additional context about the document for the model.
- `source` (Attributes): the source of the document data.

For a readable label, `title` is the attribute to use. The `source` attribute is a nested object, and it is where the document's data, file ID or URL appears.